Four levels of consequence are available when community leaders of the GitHub repository anthropics/claude-tag-plugins decide that an action violated the Code of Conduct. Correction comes first and Warning second, followed by Temporary Ban as the third level and Permanent Ban as the fourth. The Code of Conduct calls this set of levels the Community Impact Guidelines and lists them under the heading "Enforcement Guidelines".